Skipping the optional bucket for Transcripts and Safety Cases on Claude Platform can leave your team without its Safety Cases, the records of status, timestamps, policy categories, and any enforcement action taken. In the Enterprise Frontier Safeguards beta, an empty **Safety Case and Transcript storage** setting leaves a single route for receiving them, and it depends on what your organization has: access to the Safety Cases API.